**Changing settings under each delivery model**

The three delivery models for Claude Desktop on third-party (3P), the app's managed third-party inference setup, apply changes differently.

- **Enterprise Admin Console**: save the change in the console. Running apps pick it up at their next check and, for most settings, ask the user to relaunch.
- **MDM profile**: export an updated profile and push it to devices.
- **Bootstrap server**: change the server's response. Devices pick it up at the next fetch, with no profile push.